**What breaks when an organization turns off the MCP connector**

Three Claude products change behavior once an admin switches off **Allow access to the MCP connector**, the Claude Console setting for the beta feature that reaches remote Model Context Protocol (MCP) servers. Claude Managed Agents sessions lose the use of MCP servers. Message batches mark every request containing `mcp_servers` as `errored`. A regular Messages API call containing `mcp_servers` is rejected, and the error code that identifies this cause is `organization_mcp_servers_disabled`.